**Handling a mixed-format discovery set**

A discovery set can mix formats, with a contract as a PDF, a status report in Word, invoice data in an Excel spreadsheet and correspondence as emails. A lawyer who holds extra files like these can hand them over in the format they already have. Uploading them natively to Claude works because Claude handles many different types of file.